Set, clear or leave alone: those are the three things that can happen to a limiter type, such as `requests_per_minute`, when a Claude workspace's rate limits are updated. Giving the type an integer from zero upward sets the workspace's override. Giving it `null` clears the override. Not mentioning it preserves its current value. These choices are written in the `limits` array of the `POST /v1/organizations/workspaces/{workspace_id}/rate_limits/{rate_limit_id}` body, which carries one or more entries with a different type in each. The endpoint belongs to the Rate Limits API in the Admin API, and Claude Platform on AWS doesn't support it.